# Questions and answers on early releases of the Claude Agent SDK for Python

The Python SDK was named the Claude Code SDK through its 0.0.x releases and the Claude Agent SDK from 0.1.0.

**Does the SDK depend on asyncio, or can a Trio application use it?**
The asyncio dependency was removed in version 0.0.17, and the reason was compatibility with Trio.

**Must the prompt given to `query()` be a string?**
No. Version 0.0.16 added support for Message input in `query()` next to plain string prompts.

**What happens when the cwd points to a directory that is not there?**
Since that same 0.0.16 release, the SDK raises an explicit error if the cwd (current working directory) does not exist.

**Can a conversation be branched to compare two strategies?**
Yes. Session forking came with version 0.1.0. A session resumed with the `fork_session` option branches, and the branches explore different approaches from one shared starting point.

**Which Claude Code version did the SDK begin checking for?**
Release 0.1.1 added validation for Claude Code 2.0.0 or later, and an older installation caused the SDK to display a warning. That release also updated the `PermissionResult` types to match the latest control protocol, for better type safety and compatibility.

**Are the inputs to hook callbacks typed?**
They have been since version 0.1.3, which defined structures such as `UserPromptSubmitHookInput`, `PreToolUseHookInput` and `PostToolUseHookInput` with TypedDict. Callbacks receive fully typed input parameters, which gives better autocomplete in an IDE and better type safety.